For Sealed Safety Data, Enterprise Frontier Safeguards (EFS, in beta) has a fixed storage rule: the data goes to a bucket in the customer's own cloud account. Anthropic-managed storage is not an allowed home for it. The category consists of prompts, responses, and model reasoning, all encrypted in Anthropic's format. A workspace that uses EFS therefore needs customer-owned storage in place for this data.